High-impact sites that AI engines trust are the target of a marketing activity labeled "Earn trusted third-party placements." The work consists of identifying brand placements on such sites and securing them. AirOps claims this as a capability of its Claude-powered product sold through the Claude Marketplace, which is named the AirOps AI Marketing Platform.